A car-rental company's fleet agent follows packaged maintenance procedures and keeps running notes about each vehicle. Now that its tools run in the company's own container, the developer wonders whether that container's disk has become the permanent home of both.

It has not. In Claude Managed Agents, the procedures are the agent's skills and the notes live in an attached memory store. Even in an environment with `config.type: "self_hosted"`, Anthropic stores the skills and the memory store contents. They are copied into the sandbox for the session, and changes that the agent makes to memory sync back.

That sync depends on the worker, the process that executes tools on the company's side. A Python `EnvironmentWorker` uploads changed memory files before exiting when its task is cancelled, so it should be stopped by cancellation instead of by killing the process.